Snowflake appears on the Claude Marketplace under the label "AI Data Cloud" and is marked as powered by Claude. Its listing describes it as a data and AI platform with three groups of users: developers, analysts and business teams. According to that listing, these groups use Snowflake to build AI applications, to automate workflows and to answer questions from data.